Sampling, the Model Context Protocol (MCP) feature through which a server requests LLM completions from the client, is deprecated by SEP-2577 (created 2026-04-14). The proposal points to a direct alternative: a server that needs LLM capabilities can integrate with an LLM provider's API itself. Doing so gives the server full control over model selection, parameters and streaming.